The instruction "Hold our voice and the approved messaging exactly" belongs to the on-brand content prompt for Claude Cowork. It tells Claude that the guidelines are non-negotiable, so the brand guide acts as a constraint and not as inspiration. The effect shows up at review time: the reviewer judges fit instead of rewriting the tone.